Two names sit on a mid-market rep's list this morning. One person started a trial last week, and the other has never had any contact with her company. She wonders whether both should get the same voice. The tone table in the formats guide of the Common Room plugin's compose-outreach skill treats them differently. For an inbound lead, a trial user or an active community member, the tone is warm, helpful and collaborative, and the message leads with the person's activity and offers help. For cold outreach, where there is no prior relationship, the tone is professional, respectful and brief. That message leads with the signal, meaning the observed activity that prompted it, and is direct about why she is writing now.